**Does every code have to be registered somewhere before I put it on a project?**

Only in one case: the tag key, meaning the category such as `cost_code`, accepts just the values on its list, and your code isn't there yet. Such a key has `allow_any_value` set to `false` (**Predefined values only** in claude.ai). A key with `true` takes any valid value except archived ones.

When you do need to add one, use the beta Admin API for Claude Enterprise project tags and pass the tag key's ID. In the Python SDK:

```python
client = anthropic.Anthropic()

tag_value = client.beta.organization.apps.project_tag_keys.values.create(
    "tkey_011CApj74oBi3YEPAowfXi4W",
    value="CC-4410",
)
```

Each request adds one value. Everyone in your organization can see tag key names and values, so keep sensitive information out of both.